# `get_meeting_assets` Compared With `get_recording_resource` in the Zoom Plugin

The zoom-mcp skill of the partner-built Zoom plugin for Claude, published in Anthropic's knowledge-work-plugins repository, describes two patterns that look alike but answer different needs. Both open with the Zoom MCP tool `search_meetings`, which finds meetings by topic or time range. Its parameters include `q` for the search text, `from` and `to` for dates written like "2026-03-01", and `page_size`. The skill recommends this tool when a user remembers what a meeting covered but has no meeting ID to start from.

The patterns differ in their second step.

| | Search Then Inspect Assets | Search Then Inspect Recording Resources |
|---|---|---|
| First call | `search_meetings` | `search_meetings` |
| Second call | `get_meeting_assets` | `get_recording_resource` |
| Value of `meetingId` | Meeting ID or UUID | Meeting ID or UUID |
| Purpose | Summaries, recording references, linked docs and other meeting-related assets | Transcript-capable or playback-oriented resources |

According to the skill, the assets sequence is the main MCP pattern for the kinds of material in its column:

```text
Step 1:
search_meetings
  q: "product roadmap"
  from: "2026-03-01"
  to: "2026-03-06"

Step 2:
get_meeting_assets
  meetingId: "MEETING_ID_OR_UUID"
```

The recording sequence applies once the target meeting has been identified and the user needs resources suited to transcripts or playback:

```text
Step 1:
search_meetings
  q: "all hands"
  from: "2026-03-01"
  to: "2026-03-06"

Step 2:
get_recording_resource
  meetingId: "MEETING_ID_OR_UUID"
```

In both blocks, `MEETING_ID_OR_UUID` is a placeholder for the identifier of the meeting being inspected.